`max_items` is an optional Number argument of `anthropic_beta_claude_tag_bundle_targets`, the data source in the Anthropic Terraform provider (public beta) that lists a Bundle's attachments to Slack channels and Slack workspaces. It sets the maximum number of items to fetch. Leaving it unset fetches all items, and setting it to 0 has the same effect. The block below fetches at most 10.

```hcl
data "anthropic_beta_claude_tag_bundle_targets" "example" {
  bundle_id = "capp_..."
  max_items = 10
}
```